Claude Sheets has a specific default rule on Enterprise plans. Anthropic announced in the Claude changelog that the spreadsheet feature would turn on by default on January 6, and that this applied to eligible organizations that hadn't chosen a setting. The Help Center lists which organizations can use Claude Sheets. The notice appeared in the entry announcing the feature's general availability.